Dana, an operations analyst at a retail chain, wants to script a report of how Claude is configured across the company's Slack channels. She is stuck on credentials: she doesn't know what kind of key she needs or who can issue it.

For the Claude Tag API, which reads and changes Claude Tag settings on Slack channels and workspaces, the key comes from the Primary Owner of the Claude Enterprise organization. That person creates an Admin API key in claude.ai and gives it one of two scopes, `read:claude_tag` or `write:claude_tag`.

Dana's report only looks at settings, so she asks the Primary Owner for a key with `read:claude_tag`. A colleague building a tool that changes settings would ask for `write:claude_tag`. With the key, she calls the beta `/v1/organizations/claude_tag/` endpoints using the `experimental-claude-tag-2026-10-21` header.